To value five forecast years of unlevered free cash flow in today's terms, each year's figure is multiplied by a discount factor of 1/(1 + WACC)^t, where WACC is the weighted average cost of capital and t runs from 1 to 5. In an illustrative case at a 10.8% WACC, 2025 cash flow of $250M is worth $226M and 2029 cash flow of $500M is worth $299M, and all five years sum to $1,372M. That example comes from the DCF step of Task 3 (Valuation Analysis) in the initiating-coverage skill, part of the equity-research plugin in Anthropic's financial-services repository.